**Setup documentation for Enterprise Managed Auth**

Setup documentation is a guide that a connector developer publishes when supporting Enterprise Managed Auth, the Claude Team and Enterprise plan feature that Claude calls auto-connect. The guide walks customer administrators through the product's admin settings and covers how to enter a Claude issuer URL, the URL under which Claude issues identity assertions. After the developer adds the guide's URL to the connector's directory listing, Claude displays the link while an administrator sets up auto-connect.